**Anthropic's Data Processing Addendum and the Commercial Terms of Service**

The Data Processing Addendum (DPA) is an Anthropic document that is automatically incorporated into Anthropic's Commercial Terms of Service. Those terms apply to Anthropic's commercial products, of which Claude for Work and the Claude API are examples. Because the incorporation is automatic, the DPA is part of the Commercial Terms of Service by default. Use of Claude through a third-party platform or service provider is an exception, since that use falls under the platform's own terms of service.